**`response.stop_reason` in the tool search loop**

`response.stop_reason` reports why Claude stopped, and the Python tool use loop in the Claude Cookbook recipe "Tool search with embeddings" (November 24, 2025) branches on it. A value of `"end_turn"` means the conversation is complete, so the loop prints the text blocks as the final answer and exits. A value of `"tool_use"` sends the loop into processing the tool calls and gathering their results.

```python
if response.stop_reason == "end_turn":
    for block in response.content:
        if block.type == "text":
            print(f"ASSISTANT: {block.text}")
    break

if response.stop_reason == "tool_use":
    tool_results = []
```